The Enterprise Frontier Safeguards (EFS) storage template needs its 20-character `RoleDigest` in two places, the parameter and the stack name `anthropic-storage-<RoleDigest value>`. A digest that needs correcting before "Test setup" succeeds is fixed by removing the stack and the unused bucket and redeploying. A stack name that does not follow the pattern is caught without any change being made, and the remedy is to use the right value in both places. CloudFormation reports that naming problem as an error about `Fn::Select`.